**Is there one class for passage text and another for the prompt?**

*Anthropic Python SDK. Autocomplete shows lots of param types, and I'm sending citable results to `claude-opus-5-6` on the Messages API.*

One class covers both jobs. `TextBlockParam` builds the text inside a result's `content` list and also the user's question, while `SearchResultBlockParam` builds the `search_result` block that wraps the passage with its source and title. Import the pair from `anthropic.types`:

```python
from anthropic.types import TextBlockParam, SearchResultBlockParam

client = Anthropic()

response = client.messages.create(
    model="claude-opus-5-6",
    max_tokens=1024,
    messages=[{
        "role": "user",
        "content": [
            SearchResultBlockParam(
                type="search_result",
                source="https://docs.company.com/troubleshooting",
                title="Troubleshooting Guide",
                content=[TextBlockParam(type="text", text="Timeouts often come from network latency.")],
                citations={"enabled": True},
            ),
            TextBlockParam(type="text", text="What causes timeouts?"),
        ],
    }],
)
```

A result's `content` holds non-empty text only; images and other media aren't supported there.